Lucía coordinates field crews for a utility. Her crews belong only to a Slack workspace that was never paired to a Claude organization, and they share a channel with dispatch, whose workspace is paired. The utility's Enterprise Grid has just one Claude organization. She asks whether a crew member's `@Claude` request will be acted on.

Assuming Claude Tag can reply in the channel at all, it checks which workspaces the sender belongs to before acting. With no other Claude organization paired in the Grid, it acts on requests from members of the paired workspaces, such as dispatchers.

It also acts for people who belong only to unpaired workspaces, on two conditions: the app has been added to their workspace, and Slack reports a home workspace for them. The home workspace is the one Slack lists as the workspace on the person's account. Crew members who meet both conditions can use Claude there.